**Asking a question about something Claude posted on a schedule**

Suppose Friday's digest lists an open item and you want more detail, or a morning summary raises a question. Reply beneath that message in Slack and include an `@Claude` mention in your reply. A mention in a reply is how you continue from any post made by a routine, the name Claude Tag gives to standing scheduled work.